Nadia is designing a Model Context Protocol (MCP) server for a school timetable. It uses an optional add-on that only some clients understand, and her current draft carries on identically for everyone, which leaves the other clients with responses they cannot use.

MCP's rule for this mismatch is called graceful degradation. It covers extensions, the optional additions to the protocol that each side advertises in the `extensions` field of its capabilities. When one side supports an extension and the other does not, the supporting side needs to do one of two things: fall back to core protocol behavior, or, if the extension is mandatory, reject the request with an appropriate error. Nadia's server is the supporting side, so the choice falls to it. If the timetable can be delivered without the extension, the server uses core behavior; if it cannot work without it, the server returns an error.